Predictable purple gradients, cookie-cutter components and generic system fonts are common patterns in interface design, and one Claude marketplace plugin is described as steering away from them on purpose. Its listing offers those three as examples of what it "intentionally avoids" when Claude builds a frontend. The plugin in question is Frontend Design, a skill for UI/UX implementation.